**Personal, team, and private automation in one repository**

Marcus, a freelance web developer, has three scripts that he wants Claude Code to trigger automatically. One should follow him into every project, one should reach his client's whole team, and one is an experiment for a single repository that nobody else should get. He has been emailing setup instructions to teammates.

These scripts can be Claude Code hooks, which are handlers that run at specific lifecycle points, and the file holding each hook decides its scope:

- `~/.claude/settings.json` applies to all of his projects and stays local to his machine, so the personal script goes there.
- `.claude/settings.json` applies to one project and can be committed to the repo, which delivers the team script to everyone.
- `.claude/settings.local.json` also applies to one project but is not shared. It is gitignored when Claude Code saves a setting to it, so it suits the experiment.